**I've got the Python one-liner for org info. What changes in our TypeScript and Go services?**

Mostly the spelling. In Python, Anthropic's Admin API returns organization info like this:

```python
org = client.beta.organization.retrieve()
```

The common operations, such as listing members, sending invites and creating workspaces, follow the same shape in every SDK language, so a Python example translates by adjusting names and argument style. TypeScript lists members with `client.beta.organization.users.list({ limit: 10 })` and uses camelCase sub-resources such as `apiKeys` and `rateLimits`. Go capitalizes the path, as in `client.Beta.Organization.Users.ListAutoPaging(ctx, params)`, and reads organization info with `Organization.Get(ctx)`. These accessors are in SDK releases from August 26, 2026 on.